Users of Fatima's desktop app stare at a motionless spinner while a Model Context Protocol (MCP) server works through a slow export. She would like to hear from the server while the job is still running.

MCP's `progressToken` fits. Placing it in the request's `_meta` (metadata) field asks for out-of-band progress notifications, sent as `notifications/progress`. The token is an opaque string or number, and it is attached to any subsequent notifications so that they can be associated with the original request.

```json
{
  "_meta": {
    "progressToken": "export-1",
    "io.modelcontextprotocol/protocolVersion": "2026-07-28",
    "io.modelcontextprotocol/clientCapabilities": {}
  }
}
```

Fatima's app updates the export's display when a notification carrying `"export-1"` comes in. The receiver of the request is not obligated to provide these notifications, so she keeps the plain spinner for servers that send none.